Marcus joined a startup last week and inherited code in which Claude calls the company's functions. It runs, but he has never written the part that receives Claude's call, executes it, and returns the result. A colleague sent him a link to the Claude Academy course "Tool use with the Messages API".

That receive-run-return cycle is the tool loop, and the course's prerequisite concerns exactly it: anyone who hasn't written the tool loop by hand at least once should take Claude Platform 101 first. The tool use course skips that first round trip and goes straight to the problems that follow it. Marcus should finish Claude Platform 101, write the loop himself, and then begin "Tool use with the Messages API".